Amara, a graduate student, signed up for Claude's Max plan four days ago. A friend told her the plan includes money for API experiments, but she finds nothing about it under Settings > Billing on claude.ai.

The offer for monthly API credits on the Claude Platform appears only after seven days on an eligible plan, so she is three days early. Its rollout was also staged over a few days, which means some accounts saw it later than others. If it is still missing after day seven, she should check that she is on a Max, Ultra, or Team plan and holds a required role: the subscriber on Max or Ultra, a Primary Owner or Owner on Team, and Owner, Admin, or Billing in the Claude Console organization. If she still believes she is eligible, she should contact support.